`the session was stopped and nobody has sent input since`, when it appears in a `claude -p` run or an Agent SDK session, means the run was interrupted, for example with the Agent SDK's `interrupt()`. The Claude Code mod's call was refused, and nothing queues or repeats it. The mod can keep the call's arguments and make it again from a `turn.complete` hook after the next message from the user or the SDK application. Apart from `$.prompt.submit` and `$.command.run`, this handling after an interruption requires Claude Code v2.1.304 or later.